**`/skill-doctor` over Remote Control**

`/skill-doctor` produces Claude Code's skill usage report, but Claude Code doesn't send that report over Remote Control, the connection used when you drive a session from your phone or browser. Running the command there returns `Skill usage reports are not available on this connection.` To see the report, go to the machine where the session is running and enter `/skill-doctor` in the terminal, or run this in a shell on that machine:

```bash
claude -p "/skill-doctor"
```